Billable code execution and customer billing are mutually exclusive within one Claude API request. Under Linked billing, the beta feature that lets a customer's Claude organization pay for usage in your app, a request that bills the customer and also uses billable code execution features is refused with a 400. The remedy is to send it as a request that your own organization pays for. That remedy doesn't apply to an organization that Anthropic has limited to billing customers.